**Anthropic Python SDK 0.3.14: custom httpx client and root error type**

Version 0.3.14 of the Anthropic Python SDK (anthropic-sdk-python), dated 2023-10-11, added support for passing in an httpx client, so developers could supply their own instance from the httpx HTTP library. The same release exported a root error type from the package, meaning the error type at the top of the SDK's error hierarchy became available to import.